**Fixing "is Anthropic-hosted and doesn't support local OAuth" in Claude Code**

The error "is Anthropic-hosted and doesn't support local OAuth" has a two-step fix. First delete your own Model Context Protocol (MCP) server entry, so it can't hide the claude.ai connector at the same URL:

```text
claude mcp remove <name>
```

Then connect the service at claude.ai/customize/connectors, which the message calls Settings → Connectors on claude.ai. Be signed in there to the account you use in Claude Code. The connector then shows up in Claude Code automatically if your active authentication method is a claude.ai subscription login.